**Is there a Claude setup where a low-cost model does the everyday work and escalates now and then?** *We review expense reports. Nearly all are trivial; a few are tangled.*

That's the advisor tool pattern on the Claude API. A cheaper model, called the driver, handles the workload and consults an advisor on the few hard cases. It is aimed at traffic like yours: mostly routine, occasionally difficult.

The deciding question is whether you have a cheap signal to gate the consult, something inexpensive to check that marks a report as hard. Without one, the cheaper driver has to recognize the hard cases on its own. In that situation, skip the pattern or approach it warily.